**Partial and substituted answers in a RAG evaluation**

Naming the Claude Cookbooks but leaving out the Developer Console cost one answer its grade, because the reference listed both. Another answer offered the API Quickstart and Workbench where the reference said claude.ai and the web Console, and it failed too. These two cases show the rule applied to wrong answers: dropping a key element or swapping in materially different content earned an incorrect verdict. Both come from the recorded end-to-end evaluation, judged by Claude 3.5 Sonnet, in the July 2, 2024 Claude Cookbook guide "Retrieval augmented generation".